**Running Claude Code with a short-lived access token**

A GitHub Actions job can run Claude Code without a static API key or OAuth token by using a short-lived access token. Two components share the work: the Claude Code Base Action obtains the GitHub OIDC token for the workflow, and the Claude Code CLI trades it for the access token. This works only when the job is granted `id-token: write`. The method, available in `anthropics/claude-code-base-action`, is called Workload Identity Federation.